"Media and session helpers" is a group in the Zoom Video SDK Flutter module map, part of the partner-built Zoom plugin for Claude in the anthropics/knowledge-work-plugins repository. According to the map, the Flutter SDK provides helpers for audio, video and share. The group also contains a chat helper and a command channel, along with user helpers and session helpers. Recording, live stream and live transcription are covered by helpers in this group as well.